**`alwaysLoad: false` on an MCP server**

`alwaysLoad: false` is an MCP server setting in Claude Code whose effect changed in version 2.1.287, released October 1, 2026. From that release, the setting deferred every one of the server's tools behind tool search. It is set in the config of an individual server, and the deferral applies to that server's tools.

```
alwaysLoad: false
```